# Test plan: a background deploy client for Claude Managed Agents

This plan exercises a Python client that uses async tools in Claude Managed Agents (beta, header `managed-agents-2026-04-01`). The client runs a custom `deploy` tool in the background and asks for a release note in the meantime.

**Preconditions.** The tester needs the newest SDK release, an agent environment, and a credential that the SDK can locate by itself, for instance a CLI sign-in. The client is built with a bare `Anthropic()` call. Real deployment code is replaced by this stand-in:

```python
def run_deploy(tool_input: dict[str, object]) -> str:
    time.sleep(2)
    if "branch" not in tool_input:
        raise ValueError("branch is required")
    return "Deployed to staging."
```

**Case 1, normal run.** Expect `Session idle: end_turn` as the final printed line, which shows that the turn completed. Do not compare the agent's messages against fixed text or a fixed sequence, since both vary between runs.

**Case 2, draft before deploy.** Two seconds may be too short, and the stand-in can return before the draft is written. Raise the sleep to 60 seconds and use a fresh session, which gives the draft time to come first.

**Case 3, pause on a call.** When `session.status_idle` arrives with `event.stop_reason.type` equal to `"requires_action"`, the loop must continue. A call is waiting on the client, so the turn is unfinished.

**Case 4, failing tool.** Pass input with no `branch` key to the handler. It should catch the exception and send a `user.custom_tool_result` with `is_error` true and the text `Deploy failed: branch is required`. Sending nothing is a defect, because the call stays open until it gets a result.

**Case 5, exits.** The loop ends on `session.status_terminated`, or on an idle event with any stop reason other than `requires_action`.

**Out of scope.** That exit rule presumes a single `deploy` call, no budget, and no other call waiting on the client.